Once a month, leaders in an organization running Claude Cowork should see a usage update based on the rollout's defined success metrics. Once a quarter, the organization should review how adoption is progressing and adjust its targets. Users, meanwhile, should regularly get tips and spotlights on features: new plugins (bundles of skills, connectors and subagents), patterns for scheduled tasks that run on a cadence, and workflows in Chrome. These recurring activities belong to the ongoing stage that follows the launch of Claude Cowork.